A developer who gives Claude the `bash` or `text_editor` tool through the Claude API is still responsible for executing each call. Anthropic defines the schemas for those tools, but the operation itself happens in the developer's application. That places them in the same category as functions the developer defines personally, such as `get_weather`: all of them are client tools.